# Lab exercise: observe a deletion that never happens

In this exercise you run a Python worker for a self-hosted Claude Managed Agents environment (memory stores here are in beta) and watch how it treats a deleted memory.

**Setup.** Create `/workspace` before starting, because the working directory must already exist. Export `ANTHROPIC_ENVIRONMENT_KEY` and `ANTHROPIC_ENVIRONMENT_ID`, then run:

```python
import asyncio
import contextlib
import os
import signal
from anthropic import AsyncAnthropic
from anthropic.lib.environments import EnvironmentWorker


async def main() -> None:
    environment_key = os.environ["ANTHROPIC_ENVIRONMENT_KEY"]
    environment_id = os.environ["ANTHROPIC_ENVIRONMENT_ID"]
    async with AsyncAnthropic(auth_token=environment_key) as client:
        worker = EnvironmentWorker(
            client,
            environment_id=environment_id,
            environment_key=environment_key,
            workdir="/workspace",
            memory_sync_interval=10,  # seconds
            memory_sync_deletions="log_only",
        )
        task = asyncio.create_task(worker.run())
        loop = asyncio.get_running_loop()
        for signum in (signal.SIGINT, signal.SIGTERM):
            loop.add_signal_handler(signum, task.cancel)
        with contextlib.suppress(asyncio.CancelledError):
            await task


asyncio.run(main())
```

`worker.run()` lives in an asyncio task, which `SIGINT` or `SIGTERM` cancels.

**Step 1.** Start a session with a memory store attached and have the agent delete one memory file.

**Step 2.** Keep the agent calling tools. No timer drives syncing. The worker checks after each call to a tool that runs in the sandbox, such as `bash`, `read` or a custom tool, and syncs if 10 seconds have passed since the last sync. Calls unrelated to memory count. Every sync writes the store's changed memories to disk and uploads what the agent changed.

**Step 3.** Read the worker's log. With `"log_only"`, the worker makes the checks that enabled mode makes and records what it would have deleted, so the memory survives.

**Discussion.** Under the default, `"enabled"`, the memory would leave the store once a later sync confirmed the file was still gone. Even then, an SDK worker's idle upload, a graceful stop mid-session and a stopped work item send no deletions, so the memory stays unless an earlier sync already removed it. Choose `"disabled"` for a worker that must never delete from a store.